**Q: The grant's signature is valid and the agent is on our list. Can I now issue whatever the request asks for? We're serving a self-hosted Claude Managed Agents deployment.**

Not yet, because two permission checks remain on every workload authorization grant request. First, look at the `resource` parameter and confirm that this agent can use that MCP server. Second, look at the `scope` parameter and confirm that the agent can have what it requests. A request without `scope` doesn't skip the second check: evaluate it against your authorization server's default scope instead. Both checks matter because the deployment's users choose the MCP server and the scope, so a known agent may ask for something you never meant to allow.